Priya leads a small team adding live video lessons to a language-tutoring app for Android phones. Before assigning tickets, she wants the life of one call laid out from beginning to end.

The Zoom plugin for Claude has that outline. The plugin sits in the `partner-built` folder of Anthropic's `knowledge-work-plugins` GitHub repository, and its Video SDK skill includes a page titled Android Lifecycle Workflow. That page diagrams eight stages in order:

1. Fetch a token from the backend.
2. Initialize the Video SDK.
3. Join the session.
4. Bind event listeners.
5. Start local media.
6. Handle remote user/media events.
7. Leave the session.
8. Clean up listeners and media.

Priya can turn each stage into a ticket. The file is at `partner-built/zoom-plugin/skills/video-sdk/android/concepts/lifecycle-workflow.md`.